**How to Move a Zoom App from Classic to Granular Scopes**

Zoom apps built earlier use classic scopes, the legacy form of OAuth permission. New apps use granular scopes, which are finer-grained and can be flagged as optional. The zoom-oauth skill in the partner-built Zoom plugin (anthropics/knowledge-work-plugins) gives a five-step procedure for converting an existing app.

1. Open Manage, select the app and choose edit.
2. On the Scope page, go to the Development tab and click **Migrate**.
3. Review the granular scopes that were assigned automatically. Remove the unnecessary ones and mark as optional any that users may decline.
4. Test the app.
5. Switch to the Production tab and click **Migrate** there.

Step 3 is easier once the naming pattern is familiar. Every granular scope follows this format:

```
<service>:<action>:<data_claim>:<access>
```

Reading `meeting:read:list_meetings:admin` from the right, `admin` is the access value (the alternatives are `master`, or nothing at all for user access), `list_meetings` is the data category, `read` is the action (the others are `write`, `update` and `delete`), and `meeting` is the service (others include `webinar`, `user` and `recording`). Data categories also include names like `participants` and `settings`.

According to the skill, no review is needed if the app is only migrating its scopes or reducing them. The change also reaches users at different times. Tokens held by existing users go on carrying classic scope values until those users authorize the app again, whereas anyone who authorizes for the first time after the migration receives granular scopes.